**The `user_prompt` event in Cowork**

`user_prompt` is the OpenTelemetry event that Cowork logs when a user submits a prompt. It carries the standard attributes, such as `session.id`, plus four of its own: `event.timestamp` (an ISO 8601 timestamp), `event.sequence` (a counter that orders events sharing a timestamp), `prompt_length` (the length of the prompt) and `prompt` (the prompt content). Whether the prompt text is included depends on the content capture settings, which control the content that events carry in addition to metadata. Monitoring is available for Team and Enterprise plans.